**Reference: inside `matter.md` and `history.md`**

Each matter managed by the `matter-workspace` skill, in the litigation-legal plugin of Anthropic's claude-for-legal repository, has a descriptive file and a log. Both are created by `/litigation-legal:matter-workspace new <slug>`, where the slug is the matter's folder name.

**`matter.md`** begins with a work-product header whose wording depends on the user's role in the plugin config. A title and four fields follow:

```markdown
# Matter: [Client] — [short description]

**Slug:** [slug]
**Opened:** [YYYY-MM-DD]
**Status:** active
**Confidentiality:** [standard / heightened / clean-team]
```

Six sections come next, filled from the seven-item intake interview:

- *Parties* holds two intake answers: the client (the represented party, or the internal business unit for in-house work) and one or more counterparties.
- *Matter type* classifies the matter.
- *Key facts* runs 2–5 sentences.
- *Matter-specific overrides* lists departures from the practice-level playbook that hold for this matter alone, such as "Governing law: must be English law, not Delaware."
- *Related matters* gives the slugs of connected matters.
- *Notes on confidentiality* applies when the level is heightened or clean-team. It states the reason, who may see the matter files, and whether cross-matter context is allowed even if switched on globally.

Of the three confidentiality levels, heightened is the one the intake describes as prompting extra care in cross-matter settings.

**`history.md`** records events. Its header reads "Append-only event log. Most recent at top." The first entry is dated and titled "Matter opened". It notes that intake was completed, gives the slug and active status, and may add opening context that `matter.md` does not hold.